**Which strict server tools wait for a matching call before they execute? All of them?**

All but one. Under strict tool use on the Claude API, the rule is that a strict server tool runs only on a call that matches. A call that doesn't match won't cause the tool to run.

Code execution is the exception to that rule, so don't count on a non-matching call keeping the code execution tool from running. A separate condition applies to requests that Inference hooks govern: after a strict call that doesn't match, the response can stop with `schema_enforcement_failed` instead of running server tools or MCP tools. Discard any response with that stop reason, and don't run its calls.